**Modal as a sandbox provider for Claude Managed Agents**

Modal is a cloud platform built for AI workloads and a supported sandbox provider for Claude Managed Agents. Its sandboxes share the same foundation as Modal's functions, storage and networking primitives. Anthropic's announcement of May 19, 2026 says that Modal's custom container runtime delivers sub-second startup on any image, scales to hundreds of thousands of concurrent sandboxes, and provides CPU and GPU resources on demand.